# Glossary: Five Claude API Terms That Come Up When an Agent Is Slow

**Parallel tool use.** Claude asks for several independent tools within one response. The request alone saves no time. The wait shrinks only if the code has not disabled parallel calls, the application runs the tools concurrently rather than one after another, and every result returns in one user message, placed before any text. Tools that have side effects or must run in order may need to stay sequential.

**Async tools.** An arrangement for slow custom tools. The application replies to the tool call immediately, and Claude carries on with other work while the tool is still running.

**Programmatic tool calling.** Claude writes a single script that performs a series of tool calls, and the model is not sampled again until that script ends. It fits a series that needs no reasoning between calls. There is a fixed overhead, so a few small calls gain little, and so does a chain in which each call depends on reading the previous result.

**Subagent.** A separate request to Claude that handles one independent subtask in its own context and passes back only its finding. When several run concurrently, the task waits for the slowest of them instead of their total. Cost can rise, because every subagent reads its own context and requests sent at the same moment do not share a prompt cache.

**Compaction.** In a long session, older turns are replaced by a summary that the model writes on the server. Writing the summary is a generation like any other, so the main latency question is which turn has to wait for it. The model afterwards sees the summary instead of the original turns, so check recall on an eval (a scored set of test tasks).